Six parts carry a business owner from a rating to a to-do list. First is the headline rating over 90 days, set against the 90 days before. After it come the list of sources pulled, the themes in customer feedback, the reviews that need a response, the customers who have gone quiet, and finally "Do these three things this week." This is the sequence used in the Okonkwo Mechanical example report of review-reputation, a skill in the small-business plugin of Anthropic's knowledge-work-plugins repository.